**Q: I'm planning a Claude Code mod where one handler tallies tool calls and a different one displays the total. How do I get the number from the first to the second?**

Keep it in a variable in the mod's file. A mod is a Claude Code plugin written in JavaScript or TypeScript, and its event handlers are called hooks. A mod's hooks share the variables in its file, so whatever one hook records, another can show.

In your design, one hook counts tool calls as they happen, and a second hook shows that count beside the spinner.

"Hooks" here means the mod's handler functions, which run inside Claude Code. Settings hooks, which you configure in a settings file, are a separate mechanism that works from outside it.